An application that drives Claude Managed Agents sessions (beta header `managed-agents-2026-04-01`) may find a tool call paused and waiting for approval. A handler that sends `allow` to each such call is the wrong design, because blanket approval is never appropriate. When no person is watching the run, the handler should send `deny`. The pause comes from the `auto` policy, which an agent definition expresses as an object with a `type` field: `"permission_policy": { "type": "auto" }`.